A data engineer named Tobias started Claude Code in his main checkout, then asked Claude to move into a separate copy of the repository to rework an ETL script. Later he wondered where the conversation record had ended up, since the session had changed folders partway through.

Claude Code handles this for him. The separate copy is a git worktree, a working directory with its own branch. When Claude enters a worktree that Claude Code created with git, the session transcript follows: Claude Code records the session under the new working directory, in the same way the `/cd` command does. As a result, `/desktop` and `--resume` look for the session there and find it. When Claude exits that worktree, the transcript moves back the same way, so Tobias does not have to copy or relocate any session files himself.